Running the compiler-news agent is a chore that rotates among the engineers at a mobile banking-SDK shop: someone remembers, starts it and waits. They want a checked-in description of the recurring job that names the agent and where it runs.

The Field monitor quickstart in Claude Managed Agents keeps that description in a deployment file, `deployment-weekly-field-digest.yaml`, separate from the agent definition. Its opening lines are:

```yaml
name: Weekly field digest
agent: "./agent.md"
environment_id: "./environment.yaml"
vault_ids: []
```

The deployment is named `Weekly field digest`. The `agent` key holds the relative path to the agent file, `environment_id` holds the relative path to the environment file, and `vault_ids` is an empty list. Further down, the same file holds `initial_events`, `schedule` and `budget`, which supply the opening message, the weekly timing and the spending cap.